**Quickest way to get started with Claude controlling a desktop in Python?**

*Weekend hackathon, and I've never touched tool use. What can I lean on rather than wiring it all up by hand?*

Two starting points exist for the computer use tool, which gives Claude screenshots plus mouse and keyboard control.

The first is the computer toolset in the SDKs. For `computer_toolset_20260801`, the Python and TypeScript SDKs have a computer toolset class, in beta. The SDK runs the loop and the approval callback you pass in, and you supply the driver: start from a partner's, or write your own in Python or TypeScript.

The second is the complete Docker-based reference implementation:

```
github.com/anthropics/claude-quickstarts/tree/main/computer-use-demo
```